"Can you check my utils/helpers.py file for any performance issues?" gives a directory and a file name, whereas "Review my helper file" offers neither and is less helpful. The difference counts most in work that spans several files or directories. Spelling out locations this way, when needed, is what being explicit about file paths means for `str_replace_based_edit_tool`, the text editor tool in the Claude API.